**Refusal responses across Claude Platform features**

A refusal response is what comes back when a Claude model declines a request. It isn't confined to a single standalone call: refusals also show up in batches, in threads, in compaction, and in Managed Agents. An application that uses any of those four should be ready to meet a refusal there. Claude Platform's Refusal responses reference describes the fields of a refusal, when it arrives, and how it appears in each of these features.